**`server.trustedCA.configMapName` is already filled in on our self-hosted Claude Managed Agents cluster. Can I repoint it at a fresh ConfigMap holding just the mail server's CA?**

Leave it pointing where it is. Other connections can use that ConfigMap, so add your certificate authority's certificate to its existing `ca.pem`.

Creating a new ConfigMap is the path for Kubernetes installs where `server.trustedCA.configMapName` isn't set. In that case, run:

```bash
kubectl -n cma-server create configmap cma-trusted-ca --from-file=ca.pem
```

and set `server.trustedCA.configMapName` to `cma-trusted-ca`. Either way, restart the self-hosted Claude Managed Agents server once the certificate is in place, bearing in mind that a restart fails a risk detection check that is running.